**When User Profiles became generally available in Java**

General availability of User Profiles reached Java developers on 2026-10-20. The release that delivered it also let Admin API code update workspace rate limits, and it put `data_refreshed_at` and `has_more` on the pages of analytics reports. That release was Anthropic Java SDK 2.74.0. Organization webhook endpoints and enforcement events for user profiles were not part of it: they came in 2.75.0, published on the same date.